**ClickHouse Cloud and ClickHouse Agents: An Overview**

ClickHouse Cloud is a fully managed analytical database. It appears in the Claude Marketplace under the category "Analytical Database" and carries the label "Powered by Claude". The listing presents it as a service for AI applications and real-time analytics, and claims sub-second query performance at any scale.

Three kinds of users are named in the listing: data engineers, developers and AI agents. All three, it says, use ClickHouse Cloud to query millions of rows per second, so software agents are counted among the database's users alongside people.

Claude's role in the product is to power ClickHouse Agents, a feature built into ClickHouse Cloud. With ClickHouse Agents, a user queries and explores ClickHouse data by holding a conversation. The user does not write the SQL (the query language for the database) and does not write the orchestration logic that would otherwise tie several steps and tool calls together.

The listing describes the agent's work as four actions. First, the agent interprets the user's intent. Second, it plans the steps. Third, it calls tools, and these are the tools that the user has configured. Fourth, it returns the results to the user. The person is therefore responsible for asking the question and for setting up the tools, while the Claude-powered agent handles interpretation, planning and tool calls.